`claude-cli-version` is an input of the `validate-plugins` action in anthropics/claude-plugins-community, the CI action that validates Claude plugin marketplaces with `claude plugin validate`. Its default is `latest`, but that value is only a fallback. The action's README states that consumers MUST pin a version and let renovate or dependabot bump it.